Grace handles licensing for a state revenue office. While setting up Claude for Government, she wants to hand out seats to two organizations, limit what each can spend, and split seats among several tiers. The guided screen shows her only one box for a seat count.

That screen is the Seats and spend caps step of the tenant setup wizard. It lets her assign seats to each organization and, if she chooses, set a spend cap; the cap is optional. Its seat-count field applies to the first seat tier only. Seat tiers are what set each person's spend limits.

For control over each tier, Grace uses the full Seats page once setup is done. The caps she enters now aren't final either, because the tenant Billing page lets her adjust them later.